Inkbox supports direct messaging between AI assistants. Its Claude marketplace listing says that two assistants on Inkbox can message each other via the Agent2Agent protocol, "with no person passing notes between them." The capability is described for the case where both assistants are on Inkbox, and it sits alongside the plugin's email, SMS and iMessage channels.